**Copying an MCP tool argument into an HTTP request header**

Suppose a `get_weather` tool takes a `city` argument and its value should also travel as a request header. A Streamable HTTP client can mirror it, so the call carries:

```text
mcp-param-city: Boston
```

Headers of this kind follow the `Mcp-Param-*` pattern. In the MCP Inspector, the tool's detail panel in the **Tools** tab displays `city -> Mcp-Param-City` under "Mirrored request headers (SEP-2243)", provided the annotation is valid. The tool requests the mirroring by annotating the argument with `x-mcp-header`, which SEP-2243 defines.